Hana leads a small team that makes Linux desktop software. Before adding video calls with the Zoom Video SDK for Linux, she wants working projects to read. One engineer needs to capture audio and video, and another has to fit video into a windowed interface.

The video-sdk/linux skill of the partner-built Zoom plugin, in anthropics/knowledge-work-plugins, lists three sample repositories. The official raw data sample, which shows raw audio/video capture, is at https://github.com/zoom/videosdk-linux-raw-recording-sample. For Qt6 UI integration there is https://github.com/tanchunsiong/videosdk-linux-qt-quickstart, and for GTK3 UI integration there is https://github.com/tanchunsiong/videosdk-linux-gtk-quickstart. Qt and GTK are the UI frameworks that the two quickstarts cover. Hana sends the capture engineer to `zoom/videosdk-linux-raw-recording-sample`, and the interface engineer takes whichever `tanchunsiong` quickstart matches the team's framework.